**Short version, please: an `agent.custom_tool_use` event arrives from Claude Managed Agents. What are the branches?**

Branch on the event's `evaluated_permission`, which is the permission decision for that call.

- When it is `allow`, run the tool in your application and send the output as a `user.custom_tool_result`.
- When it is `ask`, the call needs a decision from your side. Send a `user.tool_confirmation`, and run the tool only after you have approved it. Its `user.custom_tool_result` follows.
- When the call is denied, do nothing with it. The tool must not run, and you send no result, not even one that reports the refusal.

On Amazon Bedrock and on a self-hosted Claude Managed Agents server, the field is present only if at least one custom tool of the agent sets `permission_policy`.